A new hire trying to understand a team's ongoing projects can have Claude review the Slack channel history, and a colleague heading into a meeting can have Claude gather the related conversations and shared documents. Both are jobs for Claude Tag, the product that makes Claude available in Slack by tagging it in a thread. It is equally the right choice for condensing a long thread, untangling a complicated discussion, drafting a reply, or asking mid-conversation about a technical concept, an industry trend or company information.